**`optionalDependencies` in Claude Code plugin manifests**

`optionalDependencies` is a plugin manifest field added in Claude Code 2.1.331. The plugins it lists are installed with the plugin whose manifest names them, and each can afterward be disabled or uninstalled on its own. In the same release, the plugin auto-update notice was improved: plugins that an update newly installs as dependencies are named separately from the plugins that were updated.

```
optionalDependencies
```